**I'm pretty new to this. I put my Notion token, the one starting with `ntn_`, into a Managed Agents vault, and the agent can't authenticate to Notion's MCP server. The same token works in my scripts. What did I break?**

The token is the wrong kind for this job. An `ntn_` token is a Notion integration token, which authenticates against Notion's REST API, and that is why scripts calling the REST API accept it. It will not work as a Claude Managed Agents vault credential for the Notion MCP server at `mcp.notion.com`, because the REST API and the MCP server use different auth systems. Hosted MCP servers typically expect an OAuth bearer token, so that is what belongs in the vault. Keep the `ntn_` token for REST calls.